**Q: If I ask Claude Tag in Slack to open a PR, does it show up as mine on GitHub?**

It doesn't appear under your name. The author of anything Claude Tag opens on GitHub is the Claude GitHub App, which is Claude's own GitHub identity. When you hand Claude a change from Slack, the draft pull request it opens carries that identity even though you made the request. In practice the pull request lands in your review queue the way any other pull request does, and your team reviews it there. Look for the Claude GitHub App as the author when you go to find it.